**Auditing how users approve Office agents actions**

A tool call by Office agents may be approved by the user individually, run under a standing approval granted earlier, or be queued for later review. Traces label these three cases `manual`, `auto_accept` and `deferred` respectively. The label is stored in `tool.accept_decision` on the `agent.tool_execution` span, the span created for each tool call. Comparing these values across an organization shows its approval patterns. The data is exported once a Claude Enterprise organization or a direct-provider deployment (Bedrock, Vertex AI, gateway) configures its own OpenTelemetry collector.